**`directoryRead` setting**

`directoryRead` is the single extension-specific setting in SEP-2640 (MCP Skills Extension, created 2026-04-23, status Final). It is a boolean with a default of `false`. Setting it to `true` states that the server implements `resources/directory/read`, the optional method that lists a directory resource's direct children. Clients MUST NOT call that method against a server that has not declared `directoryRead: true`.

```json
{
  "capabilities": {
    "extensions": {
      "io.modelcontextprotocol/skills": {
        "directoryRead": true
      }
    }
  }
}
```